Slash commands in SonarSource's SonarQube plugin for Claude give on-demand access to five kinds of SonarQube information: quality gate status, open issues, coverage, duplication metrics and dependency risks. The user gets these without leaving the terminal. One of the commands checks quality gates:

```
/sonarqube:quality-gate
```